**Q: I made a task tracker artifact that saves my tasks. If I add it to my Claude profile, will people see an empty tracker or my actual tasks?**

Anyone signed in to Claude can see the artifact's shared data, so expect them to see what you've saved there. That can include data the page doesn't show. They see it as it is now, so check the data before you add the artifact and again whenever you save more.

People who aren't signed in don't see the saved data. If someone makes their own copy of the tracker, the copy starts with no saved data. Adding artifacts to a Claude profile is available on Ultra plans, where profiles are in beta.